A 99-year term and a $1 cap are the examples given of implausible values in a contract review table. Values like these get marked `needs_review`, which hands the decision to a human. The columns concerned, those typed `date`, `duration` or `currency`, also have their format consistency checked and normalized. Both rules come from Step 4, the normalization pass, of the `/tabular-review` skill in the corporate-legal plugin, found in the anthropics/claude-for-legal repository.